**HackerOne and Anthropic's security program**

HackerOne is the service through which Anthropic manages its security program. Claude Code falls under that program, which makes HackerOne the channel for reporting a security vulnerability found in Claude Code. Anthropic takes these reports through a form hosted on HackerOne. A security researcher or developer who discovers a flaw in Claude Code sends the details to Anthropic by filling in that form.